**Briefing: how two monday.com executives explain the agent-first rebuild**

*Subject.* monday.com, a work management company, rebuilt its platform around Claude so that people and AI agents work together in it. Two executives gave their reasoning in a claude.com article dated August 20, 2026.

*Background.* The rebuild came in three phases. The opening phase put AI capabilities into the original platform and peaked in May 2025, when monday held an internal "AI month" and spent four weeks shipping AI features or products company-wide.

*The diagnosis.* Orly Stern Izhaki, monday.com's VP of Product, AI Works Platform, described the result this way: "We were building 'AI dust', sprinkling automations onto existing workflows without embedding them within or changing the product's fundamental value proposition." Izhaki added that users got help summarizing text and categorizing information, but that the features "weren't creating sustained usage patterns."

*The conclusion drawn.* "Adopting AI features is not the same as becoming an AI company," Izhaki said. Izhaki's team then set out to reimagine monday completely, turning a work management tool into a place where people and agents get work done together. The mandate came from the top, yet each team and each employee had to translate it into concrete product choices and build their own agents.

*The scale of the decision.* Daniel Lereya, chief product and technology officer, called the shift to an agent-first product "one of the most significant decisions we've made as a company." In his words, "It meant fundamentally reimagining what the platform should do, not just adding AI to existing workflows." He said the company's vision is for monday to be the place where people and AI agents work together seamlessly, and he named Anthropic and Claude as trusted partners in bringing it to life.